A product manager at a magazine subscription service has moved sign-off for plan changes to a new review screen, but the assistant keeps pointing staff to the old place. She asks whether the wording can be switched during a conversation. In the merchant agent from anthropics/commerce-agents, it cannot, because the two settings involved render into the static prompt and into refusals.

The settings are `require_host_approval`, which makes `apply_change` succeed only for changes that host code has approved, and `approval_surface`, which should name the real surface where approval happens. Both are set per deployment, and a change to either one is a redeploy. Her team's fix is to put the new review screen's name in `approval_surface` and redeploy the agent, after which the prompt and the refusals carry the new name.